Felix builds an extension that modifies Claude Code from inside. He used one catch-all listener for every event and, from there, tried to add his own entry to the `$` nouns. After an update the listener still sees the event, but his addition has no effect.

His extension is a mod, and the event is `engine.create`, whose hook can add or withhold `$` nouns. Claude Code 2.1.323 (November 12, 2026) changed mods so that a `*`, namespace or negated hook on `engine.create` only observes. To add or withhold a `$` noun, a mod must hook `engine.create` by name.

Felix replaces his `*` hook with one that names `engine.create`, then runs:

```bash
claude plugin validate
```

The same release changed this command to fail a mod whose `engine.create` hook isn't written in the one accepted form. Mods that are already installed keep loading.